Holding back an answer when confidence does not support it, rather than bluffing a solution, is a stance described as calibrated abstention. One competition math plugin in the Claude marketplace on claude.com claims this stance in its own listing, placing it alongside adversarial verification of proofs. That plugin is Math Olympiad, whose description ends by putting calibrated abstention ahead of bluffing.